**What does already_registered mean for an S3 bucket?**

*Activate returned one failed check, `already_registered`. We never registered this bucket in our current Anthropic org, and the old org we had was deleted. How can it be taken?*

When `failed_checks` contains a single object with `check` set to `already_registered` for Amazon S3 External Storage (customer-owned storage for Enterprise Frontier Safeguards, in beta), there are two possible meanings. Either a different Anthropic organization has used some part of this setup, or a different AWS account is using the bucket name.

Deleting the old organization doesn't rule it out as the cause. External Storage that belonged to a deleted organization may still count as one of those uses.